`BetaManagedAgentsFileResourceParams` describes an uploaded file to mount when a Claude Managed Agents session is created with the PHP SDK (beta namespace, SDK 1.0.0 or later for this form). Its `with()` method takes `fileID`, the ID returned by the upload, and `mountPath`, the path for the mount. The object goes in the `resources` array of `sessions->create()`.

```php
use Anthropic\Beta\Sessions\BetaManagedAgentsFileResourceParams;

$session = $client->beta->sessions->create(
    agent: $agent->id,
    environmentID: $environment->id,
    asyncTools: ['type' => 'enabled'],
    resources: [
        BetaManagedAgentsFileResourceParams::with(
            fileID: $file->id,
            mountPath: '/data.csv',
        ),
    ],
);
```